The web fetch tool (`web_fetch`) on Claude Platform retrieves full content from specified webpages and PDF documents, and it is eligible for zero data retention (ZDR). That eligibility has conditions. Restrictions apply to Covered Models, and the tool versions from `web_fetch_20260209` onward are not eligible for Legacy ZDR or EFS ZDR by default. The status is stated for requests to `/v1/messages` that use the `web_fetch` tool.